**Telling an agent when a job is big enough**

A developer supporting a university grants office has one agent that gets both small questions about a single application and requests to review a whole funding round. He wants the agent to fan out to many agents for the second kind of request, and he is looking for the place to say so.

In Claude Managed Agents, that place is the system prompt. Dynamic workflows, in beta as of October 9, 2026, let the agent write a program that sends many agents out in phases and merges the results; the server runs it in the background as a workflow run. Setup has two steps. First he sets the agent's `multiagent` field:

```json
{"type": "multiagent_20261001", "workflows": {"type": "enabled"}}
```

Then he uses the agent's system prompt to tell it when to start a workflow run, which in his case means describing the full-round reviews.